Thinking titles, the beta status lines that the Claude Messages API streams while Claude thinks, need three things in a request. The request must stream, `thinking.display` must be `"titles"`, and the beta header `thinking-display-titles-2026-12-01` must be sent, on each request. In the Python SDK, the two settings are arguments to `client.beta.messages.stream`:

```python
betas=["thinking-display-titles-2026-12-01"],
thinking={"type": "adaptive", "display": "titles"},
```

Setting `"titles"` while leaving out the header produces a 400 error.